**Can Claude Science pull together an overview of a disease, with trials, recalls and adverse events?**

Yes. The Drug research plugin, in the **Claude Science: Life sciences** set in Claude, builds a dossier on a disease or condition.

It covers ChEMBL, ClinicalTrials.gov, Drugs@FDA, Open Targets, openFDA, and PubMed. The openFDA coverage includes drug labels, adverse event reports, recalls, shortages, and the National Drug Code Directory. For what you named, ClinicalTrials.gov is the trials resource, while recalls and adverse event reports come through openFDA.